70 days, then 29 days, then under one day: each successive stopgap held for less time than the one before it. The first was moving to a bigger machine, the second was sharding state across several workers, and the third was restarting every day. All three were applied to the test impact analysis service that chooses tests for changes at Anthropic, according to an account Sachin Malhotra published in September 2026.